**Why MCP error results bypass schema checks in the Rust client**

When a Model Context Protocol (MCP) tool fails, its result contains a message and not the structured data that its `outputSchema` describes. The Rust tutorial client therefore lets any result flagged with `is_error` pass unchecked, testing the flag with `result.is_error.unwrap_or(false)`. Tools lacking a compiled `jsonschema` validator also pass without a check. Both exemptions sit at the top of this method on `MCPClient`, named `validate_tool_output`:

```rust
fn validate_tool_output(&self, name: &str, result: &CallToolResult) -> Result<()>
```